**Skipped files and unrun tests**

A wrong answer traced to a file Claude never opened, tests it never ran, or work it never rechecked suggests that Claude didn't try hard enough. This diagnosis is most relevant for users who had chosen a setting beneath the model's default. The fix, according to Lydia Hallie's July 7, 2026 article on Claude Code, is to pick a higher effort level, the control that determines how much work Claude puts into a request.